SEP-2148, the MCP Contributor Ladder created 2026-01-15 for the Model Context Protocol project, addresses security through four measures. Privileges escalate gradually, under timeline requirements. Members, one of the ladder's roles, must use two-factor authentication. Sponsorship spans multiple organizations to prevent capture. Maintainers, a role that requires prior Member status, must go through security onboarding.